**`forceLoginMethod: "gateway"` and `forceLoginGatewayUrl` in Claude Code**

`forceLoginMethod` set to `"gateway"`, or `forceLoginGatewayUrl`, in a machine's managed settings makes a Claude Code session use the gateway sign-in alone:

```json
{
  "forceLoginMethod": "gateway"
}
```

Two more conditions must also hold. The session starts from a terminal or IDE, and no cloud provider is selected through a variable such as `CLAUDE_CODE_USE_BEDROCK` or `CLAUDE_CODE_USE_VERTEX`. The behavior requires Claude Code v2.1.261 or later, or v2.1.265 or later on a machine that sets only `forceLoginGatewayUrl`.